**What a hostile webpage can try against a Claude agent**

Internal services, files on the browser host, and actions that have real effects are all within the reach of an attempt by a webpage. The attempt can come from the page itself or from text that someone injected into it. The route is Claude's own loop: a supported model such as `claude-sonnet-5-5` picks its next browser step based on what it just read. This is why the browser toolset, available in beta in the Python and TypeScript SDKs, should run with safeguards on anything other than a throwaway browser.